Lena, a backend developer at a publishing company, is reviewing a colleague's setup for letting a job sign in with a token. Two conditions are filled in and the others are blank. She wants to know whether a token must meet both or only one, and what the blanks do.

In the Claude API, a federation rule's `BetaFederationRuleMatch` object answers the question "Does the incoming JWT qualify?", where a JWT is a JSON Web Token. Its logic has two parts: all populated fields must pass, and omitted fields are skipped.

Suppose the colleague populated `subject_prefix` and `audience`. A JWT must then pass both, and passing one is not enough. The omitted `claims` and `condition` fields are skipped. Not everything can be left out, though: at least one of `subject_prefix` (other than a wildcard-only value like `*`), `claims`, or `condition` is required.